# Anatomy of a Stop Rule in Hookify: `require-tests-run`

Hookify is a plugin in Anthropic's claude-plugins-official GitHub repository. It lets a user create hooks without editing `hooks.json` files. Each rule is a lightweight markdown file that defines a pattern to watch for and a message to show when the rule matches. One of the plugin's examples, stored at `plugins/hookify/examples/require-tests-stop.local.md`, is a rule named `require-tests-run`. Its purpose is to block Claude from stopping if no test commands appear in the transcript.

The rule file has two parts. The first is the YAML frontmatter, the block of settings between the two `---` lines at the top:

```yaml
---
name: require-tests-run
enabled: false
event: stop
action: block
conditions:
  - field: transcript
    operator: not_contains
    pattern: npm test|pytest|cargo test
---
```

Four simple settings come first. `name` identifies the rule, `enabled: false` leaves it switched off, `event: stop` ties it to stopping, and `action: block` states what it does when it matches. A `conditions` list follows them. The second part of the file is the markdown body below the frontmatter, which is the message shown when the rule matches.

The `conditions` list holds exactly one entry. Its `field` is `transcript`, so the transcript is what gets examined. Its `operator` is `not_contains`, so the rule looks for an absence. Its `pattern` is `npm test|pytest|cargo test`, which names three test commands. Taken together, the condition is meant to trigger when none of `npm test`, `pytest` or `cargo test` appears in the transcript.